During a busy afternoon, a support engineer notices that her MCP server reports users as missing when the upstream API is merely rate limiting it. Her handler treats every failure alike. The resource-template example in the mcp-builder skill's SDK v2 guide (anthropics/skills repository) separates the cases. A malformed URI variable throws `ProtocolError` with `ProtocolErrorCode.InvalidParams`. `ResourceNotFoundError` is thrown only for an upstream 404, since only a 404 means the resource is missing. A 401, 429 or timeout keeps its own error:

```typescript
if (!/^U\d+$/.test(String(userId))) {
  throw new ProtocolError(ProtocolErrorCode.InvalidParams, `User IDs look like U123, got "${userId}"`);
}
const user = await apiRequest<unknown>(`users/${userId}`, {}, ctx.mcpReq.signal).catch((error: unknown) => {
  if (error instanceof ApiError && error.status === 404) throw new ResourceNotFoundError(uri.href);
  throw error;
});
```

`apiRequest` and `ApiError` are the example's own helpers; `ApiError` keeps the HTTP status so that a 404 can be told from other failures.